# `error.type` on failed Claude request spans

`error.type` is a string attribute on the OpenTelemetry span for a failed Claude API request. It holds the request's error type, for example `rate_limit_error`. On API spans, which the Claude API emits, the value is `api_error` when a failure in the API ends the request or its stream without an error response. SDK spans for requests, which the Anthropic SDK emits, can also carry other values in this attribute.